Claude Sonnet 5.6 works with async tools, the Messages API feature for reporting a slow tool call as running and sending its result later, on all but one of the platforms that offer them. It is listed for the Claude API, Claude Models on Google Cloud (Anthropic managed and Google managed), Microsoft Foundry (hosted on Anthropic and hosted on Azure), Claude Platform on AWS, and Amazon Bedrock (bedrock-runtime). The bedrock-runtime support is through InvokeModel only, excludes Converse, and isn't available in AWS GovCloud. Amazon Bedrock's own list leaves Claude Sonnet 5.6 out.